**Q: New to Claude Code mods here. My editor has no idea what `$` or `e` are in my hooks. Where do I get autocomplete?**

Claude Code writes the types for you. A mod's hooks receive `$`, the mods API, and `e`, the event's input, and both are described by TypeScript declaration files placed in the mod's `.claude-plugin/types/` directory. Claude Code writes them in two situations: when it loads a mod from `--plugin-dir` in an interactive session, and when it loads a mod that Claude wrote for you. To produce them for your own mod, start an interactive session:

```bash
claude --plugin-dir ./first-mod
```

The declarations match the exact events, mods API methods and elements of the Claude Code version you're running, which lets your editor autocomplete and type-check the hooks. Mods call for Claude Code v2.1.287 or later.